# How to Look Up an Organization User with the Anthropic Terraform Provider

These steps read a User of an Anthropic organization through `anthropic_organization_user`, a data source in the Anthropic Terraform provider. The provider is beta pre-release software.

**1. Declare the provider.** Use `source = "anthropics/anthropic"` and run `terraform init`. No other source address is official. A provider runs with access to your Anthropic credentials, and one installed from another address could read them.

**2. Pick an argument.** The data source offers two optional arguments: `user_id`, a String, and `find_one_by`, a nested set of filter attributes.

**3. Pass the ID if you have it.**

```hcl
data "anthropic_organization_user" "by_id" {
  user_id = var.user_id
}
```

**4. Filter if you lack the ID.** Inside `find_one_by`, two optional filters are available. The `email` filter is a String that filters by user email, and the `roles` filter is a List of String that filters by role.

```hcl
data "anthropic_organization_user" "by_role" {
  find_one_by = {
    roles = ["admin", "billing"]
  }
}
```

**5. Check what the role list means.** The `roles` filter keeps items whose `role` equals one of the supplied values. It is repeatable, and the values are OR'ed together, so the list above matches a `role` of either `admin` or `billing`. Both of those values belong to Console and API organizations.

**6. Avoid an empty list.** Setting `roles` to an empty list matches nothing. It does not act as a wildcard for every role.